Under the rules of ppt-template-creator, a skill in Anthropic's anthropics/financial-services repository that turns PowerPoint templates into reusable skills, every generated skill must always bundle the .pptx file in its `assets/` folder. Its SKILL.md must also be self-contained, with all instructions embedded and no external references. The resulting layout, where `[company]` is a value to be filled in, looks like this:

```
[company]-ppt-template/
├── SKILL.md
└── assets/
    └── template.pptx
```